`caseIdentifierUUID` is the identifier that every later Learning Commons Knowledge Graph call takes once a standard has been resolved in the k12-check-for-understanding skill (anthropics/k12-teacher-skills). The skill has Claude store it alongside two other values: the standard's code and its verbatim statement, which goes in the meta block and is never paraphrased. Claude is also told to confirm that the resolved standard matches what the teacher asked for.